To decide on `/code-review` findings individually in the Claude Desktop Code tab, you can view them in the diff view, where each finding in the current diff sits at the line it concerns. For each one, either dismiss it or click **Fix this one**. This stepwise review is available in local, SSH, and WSL sessions, and you start it from the **Code review** card by clicking **Walk through in changes**.